An HR lead at a school district is drafting staff rules on AI. His first version flags anyone who admits to using Claude or a similar tool for extra scrutiny, on the assumption that caution will make people careful.

That approach works against what he wants. Anthropic's AI Fluency guidance advises organizations to avoid policies that treat AI use as inherently suspect. The aim is responsible use, and responsibility depends on honesty, so a workplace that penalizes honesty will not get responsibility either. A better draft supports AI diligence statements, which are open acknowledgments of AI's part in a piece of work, combined with the author's accountability for it. He can remove the language that casts disclosure as a red flag, since staff who find disclosure risky tend to stop using AI or stop telling the truth about it.